"AI Fluency: Framework and foundations" is a resource listed under "Start here" in Claude Academy's "Collaborating with AI" collection. It teaches people to collaborate with AI effectively, efficiently, ethically, and safely. The teaching rests on the 4D framework, whose four parts are Delegation, Description, Discernment, and Diligence.